Sarin Devraj, an executive at Tome, explained in Anthropic's case study why strategic insight matters in sales: "At the end of the day, what signals whether a company needs your product is their overall strategic initiatives happening at that business." The case study says that Claude's insights in Tome's sales assistant allow reps to reach out with messaging relevant to an account's most pressing priorities.